**Q: Edge case: 1Password fills my login for Claude, but the site rejects the submission. Is my password left sitting in the form when Claude gets the page back?**

It isn't. When a submission fails, 1Password clears the values it filled before returning control, so those credentials are no longer in the fields.

1Password for Claude has a second safeguard at this stage. After filling a login, 1Password checks that no credentials were exposed on the page. Both behaviors belong to 1Password for Claude, the integration that lets Claude sign in with stored 1Password logins during browser tasks. It is in beta for paid plans (Pro, Max, Ultra, Team, Enterprise) on Claude Desktop for macOS and needs Claude in Chrome.